**Our team hands Claude long jobs in Slack and sometimes doesn't check back for a while. How do we keep its output from vanishing?**

Make sure nothing lives only in the thread's workspace. Claude Tag does its work for a thread in an isolated workspace that is recycled after a period of inactivity, and files kept only there are lost. Branch pushes, pull requests and thread posts survive.

For long-running work, ask Claude to commit and push early, or to post drafts into the thread as it goes. Also build saving into the task's definition of done, meaning your statement of what counts as finished. Put "push the branch" or "post the file" in the request itself, so the task includes moving the result out of the workspace.